A grant-writing tool serves thirty nonprofits through one shared HTTP wrapper around the Claude API. Its own marketing team uses the same wrapper for newsletter drafts. The developer wants each call tied to the right organization and wonders whether internal calls need a placeholder value.

On a platform offering Enterprise Frontier Safeguards (EFS), each onboarded customer has a user profile, and its ID travels in a header on every request made for that customer:

```
anthropic-user-profile-id: <the nonprofit's user profile ID>
```

The wrapper can look up the ID in the customer record, where the platform stored it during onboarding. The newsletter drafts need no placeholder. They count as the platform's own use, so they go through the platform's internal organization and carry no user profile ID at all.